# Terminology note: the word "command" in Claude Code

People who use Claude Code meet the word "command" in three unrelated places.

| Use | Example | Meaning |
|---|---|---|
| Prompt command | `/model` | A reusable instruction invoked by typing `/name` in the prompt |
| CLI subcommand | `claude mcp add` | A subcommand of the `claude` CLI |
| `command` field | Part of a stdio MCP server entry | The executable that Claude Code launches to start the server |

The `/name` kind has nothing to do with the other two. The `command` field names a program, not an instruction for Claude.

## Kinds of `/name` entries

**Built-in commands** such as `/clear`, `/model`, and `/compact` control the session. They execute fixed logic.

**Your own commands** come from files you place in `.claude/commands/` or from a plugin you install. For anything with multiple steps, skills are the recommended packaging.

**Bundled skills** ship with Claude Code and are typed the same way: `/batch`, `/code-review`, `/debug`, and `/loop` are examples. They are prompt-based playbooks. Instead of running fixed logic, a bundled skill hands Claude a detailed prompt and lets Claude orchestrate the work, which can mean spawning agents, reading files, and adapting to your codebase.

## A quick test

Ask what happens after you press Enter. With `/clear`, Claude Code carries out built-in logic. With `/debug`, Claude receives a detailed prompt and orchestrates the work from there, so what it does can depend on the code it finds.